Three possible exposures call for the same reaction in a Claude Enterprise MCP tunnel: an Owner's account, a private key, or the connect token and setup token together. Any of them means responding to a compromise. When just one kind of token may have got out, for instance a setup token while the connect token, keys and Owner accounts are unaffected, the matching procedure is the response to a token leak.